**Q: Getting a 404 when I DELETE a workspace from a telemetry destination. The workspace exists. Why?**

The beta Remove a Telemetry Destination Workspace endpoint of the Claude API answers 404 when the workspace isn't on that destination's workspace list. A workspace can exist in your organization and still be absent from the list, in which case there's nothing for `DELETE /v1/organizations/telemetry_destinations/{destination_id}/workspaces/{workspace_id}` to remove.

Compare the `wrkspc_...` ID you sent with the workspaces listed on the `tdst_...` destination. Archiving isn't the cause, since archived workspaces can be removed too. A destination with no list at all (`workspaces.type` of `all`) produces a different status, 400.